Fetching a Claude Enterprise organization's Connector (a remote MCP server it has added) from a shell takes the Connector's ID in the URL and three headers: `anthropic-version: 2026-10-21`, the required `anthropic-beta: ce-connectors-2026-09-16`, and `Authorization` with a Bearer key.

```bash
curl https://api.anthropic.com/v1/organizations/connectors/$CONNECTOR_ID -H 'anthropic-version: 2026-10-21' -H 'anthropic-beta: ce-connectors-2026-09-16' -H "Authorization: Bearer $ANTHROPIC_API_KEY"
```

The command calls Get Connector in the Claude API's beta Connectors API, which is exclusive to Claude Enterprise and closed to HIPAA-readiness-enabled and Claude Platform (Claude Console) organizations.